In a recruiting startup's codebase, one module both books Zoom interviews and handles the notifications Zoom sends back. The backend engineer who inherited it wants to know where to draw a line through it.

The distributed meeting architecture in the partner-built Zoom plugin (anthropics/knowledge-work-plugins) draws that line as its first core consideration, called separation of planes. The command plane holds the REST APIs for meeting creation and update. The event plane holds webhook ingestion and asynchronous projection, where projection means turning incoming events into stored meeting state.

The plugin's TypeScript examples follow the split. `createMeetingCommand` is the command plane example and calls the Zoom REST API. The event plane example contains `verifyWebhook`, `ingestWebhook` and `projectEvent`, which check, queue and apply webhook events. The engineer can sort the module's functions into those two groups.